**Q: In m5-onboard's `onboard.py --apps buddy`, what is "buddy"? Could I put something else there?**

`buddy` is a known apps name in the `onboard.py` script of the m5-onboard skill (cwc-makers plugin). It resolves to the `buddy/device/` directory in the `moremas/build-with-claude` clone. That directory holds a custom launcher, Hello, the Claude Buddy BLE client and Snake. The shipped apps, Claude Buddy, Snake and Hello, talk over BLE or USB.

You can pass something else. Any `--apps` value other than `buddy` is treated as a filesystem path. When a user is provisioning a device like one they worked with before ("same thing as last time", "another Buddy"), the skill defaults to `--apps buddy` unless they say otherwise.